**Annotated checklist: Anthropic's four practices for evaluating a new model**

Anthropic's article "How to evaluate new models: four best practices from six teams" looks at Optiver, Rogo, Deloitte, Walleye Capital, Factory and Box, and ends with four practices. The notes on items 2 and 3 come from Factory and Box.

**1. Start from the inputs and standards of the real work.**

**2. Sweep every effort level, set a default, and revisit with each new model.**
Effort determines how much a model reasons, checks and explores before answering. For Factory, a maker of AI coding agents for the enterprise, the setting affects what customers pay and how long they wait. Zimu Li, Member of Technical Staff, said Factory defaults to the reasoning level that best balances cost and results. Historically that level has been a high effort setting.

**3. Score more than the task pass rate, including latency, cost, and variance.**
Box, an Intelligent Content Management platform, covers all three. On the run it grades, Box tracks time to finish, cost, tokens and tools called. It then checks how consistent results are across repeated runs, because customers tend to apply the same task to every contract or invoice. "One run tells you what a model can do, repeated runs tell you what it will do," said Yashodha Bhavnani, VP of AI Products at Box. She added that inconsistency costs more than the bad deliverable, since it also removes the ability to trust the good ones.

**4. Retire tasks and build harder ones as your eval nears saturation.**
An eval is near saturation when models pass nearly all of its tasks.